An email lands at a small catering company, apparently from a produce supplier, saying that invoices should now be paid to a different bank account. The owner is tempted to have a quick confirmation written. The triage rules of the inbox-manager skill in Anthropic's Small Business plugin treat this as a case of changed payment details. That signal covers new bank or remit-to information, an urgent wire request, and a lookalike sender domain, meaning an address that resembles the real one. The handling has three parts. The message goes in "Needs you," the bucket for mail the owner personally must deal with. No reply is ever drafted for it. The change should be verified by phone, so the caterer's next step is to call the supplier.